**An empty timestamp on a stop request**

A Go client for Claude Managed Agents (beta) asks an agent to stop, inspects the event, and finds `time.Time{}` where it expected a timestamp. Ruby would show `nil`, Java `Optional.empty()`, Python and Rust `None`, and the raw value is `null`. All of these mean that the request was queued but the agent hasn't applied it yet, so the session status remains `running`. The send call doesn't block until the stop happens. The field in question is `processed_at` (`ProcessedAt` in Go) on the `user.interrupt` event.